**Row structure of `GET /v1/organizations/analytics/usage`**

The Claude API's beta endpoint `GET /v1/organizations/analytics/usage` returns one row for each combination of the requested `group_by[]` dimensions that has usage in the range. When `time_bucket_width` is set, the time bucket is part of that combination too. Rows are ranked by the `order_by` metric or ordered by time bucket. The result is not a capped top set: every combination comes back across pages. A request with neither `group_by[]` nor `time_bucket_width` yields a single row that aggregates the whole range.

```
GET /v1/organizations/analytics/usage?starting_at=2026-03-01T00:00:00Z&group_by[]=model&group_by[]=workspace_id
```